**Auto-install** in Claude for Government installs a plugin on every member's Claude Desktop with no action from the member, but it does not force the member to keep it. A member is able to remove a plugin that the administrator installed automatically. The plugin then stays removed on the device where the member removed it.